**Q: Programmatic way to pull Claude usage and spend, sliced and filtered?**

Use the Usage and Cost Analytics API on Claude Platform. It provides usage endpoints and cost endpoints, with dimensions for breaking the data down and filters for narrowing it.

Two constraints affect your design. First, the API uses a beta header, so include that header in your requests. Second, it limits both date ranges (the period a query covers) and time buckets (the intervals the data is grouped into). Check those limits before you decide how long a period a reporting job asks for and how finely it divides that period.